A platform engineer, Farah, wants Claude to go beyond commenting on stale endpoint docs. It should edit the files and commit them to the same pull request. She needs to know what access and checkout settings that takes.

The documentation sync example in the Claude Code Action solutions guide shows the combination. The job has write permissions for doc updates: `contents: write`, `pull-requests: write` and `id-token: write`. The checkout step targets the pull request's branch through `ref` and sets `fetch-depth: 0`:

```yaml
permissions:
  contents: write
  pull-requests: write
  id-token: write
steps:
  - uses: actions/checkout@v6
    with:
      ref: ${{ github.event.pull_request.head.ref }}
      fetch-depth: 0
```

The allowed tools cover file operations and git:

```yaml
claude_args: |
  --allowedTools "Read,Write,Edit,Bash(git:*)"
```

`Read`, `Write` and `Edit` handle the files, and `Bash(git:*)` supplies the git tools Claude uses to commit the documentation updates.